**How many threads can a project chat run at once in Claude Desktop on third-party (3P)? Is five a hard cap?**

Five is the base figure, and newer versions can exceed it. A project chat, enabled with `projectCoordinatorEnabled`, is where Claude starts a thread for each piece of work. Each thread is a task of the project, and up to five threads of one project work at a time.

In Claude Desktop 20.12914.0 or later, a project can go over five until the threads at work across all projects reach one for each 3 GB of the device's memory. On a device with less than 18 GB, that ceiling is six. With 24 GB, for example, a project can pass five until eight threads are at work in all projects together.